**Q: Where are the slash commands for the Brand Voice plugin defined, and how many can I run?**

They live in the `commands/` directory of Brand Voice, the Claude Cowork plugin built by Tribe AI. There are three files, and each defines one slash command, an explicit entry point that you type to trigger a workflow:

```
commands/discover-brand.md        /brand-voice:discover-brand
commands/enforce-voice.md         /brand-voice:enforce-voice
commands/generate-guidelines.md   /brand-voice:generate-guidelines
```

Each file name matches its command name after the `/brand-voice:` prefix. The discover command searches your connected platforms for brand materials, the generate command produces brand guidelines, and the enforce command writes content against those guidelines.